A block from the Claude Enterprise IP allowlist (beta) cuts off a user's access without ending their running work. A task that Claude is working on in a chat can continue for up to 24 hours. Cloud scheduled tasks have no time limit and keep starting runs on schedule or on GitHub events; this covers scheduled tasks in Cowork and in the unified Claude experience, plus Claude Code cloud scheduled tasks. From outside the list, the user can neither open nor control that chat, and can't open or change those scheduled tasks in the Claude apps.